1Password is Anthropic's recommended passkey provider for approving Claude's website sign-ins, with Apple Passwords recommended for people who use only Apple devices. Google Password Manager is also supported, but its passkey works only in Chrome, so pick a provider that covers all your devices. You confirm the passkey by face, fingerprint, screen lock, or phone, and Claude helps create it on your first save. It is required by the "Ask every time" mode of saved logins, a beta feature gradually reaching US users on Pro, Max, and Ultra plans.